Hana administers the Amazon Bedrock setup for a small game studio. One memory store is full of outdated test data, and its ID is written into a dozen configuration files. Her plan is to wipe the store and put a fresh one in its place under the same ID, so the files stay untouched.

That plan doesn't work with the Claude API's beta Delete a Memory Store endpoint on Amazon Bedrock, `DELETE /anthropic/v1/memory_stores/{memory_store_id}`. Deletion is permanent in two ways: it can't be undone, and no other memory store can take the deleted store's ID. Any replacement store will have a different `memstore_...` ID, so Hana would need to update her configuration files to point at it. She should send the DELETE request only once she is sure the old store is no longer needed.